Tomás trains new hires at a lending office and is writing a reference card on what Claude can reach when it works with loans and with applications in nCino Mortgage. He needs the exact tool names. nCino Mortgage LO MCP, a Claude marketplace plugin for managing that pipeline by conversation, lists four tools for each, named for the same four verbs: create, get, list and update.

Loan tools:

```
ncino_mortgage_create_loan
ncino_mortgage_get_loan
ncino_mortgage_list_loans
ncino_mortgage_update_loan
```

Loan application tools:

```
ncino_mortgage_create_loan_application
ncino_mortgage_get_loan_application
ncino_mortgage_list_loan_applications
ncino_mortgage_update_loan_application
```

On his card, Tomás notes that loans and loan applications have separate tools, and that the two list tools end in a plural while the other six names are singular.